**The Pendo Connector for Claude: An Overview**

Pendo is one of the services that Claude can reach through a connector listed in the Claude marketplace. Its page, at claude.com/marketplace/plugins/pendo, carries the short description "Connect to Pendo for product and user insights" and an "Add to Claude" link. A connector, in this setting, is a link between Claude and an outside service, and the Pendo connector brings product analytics and behavioral data into AI environments.

The listing describes three kinds of work that the connector makes possible. The first is access to metadata, meaning descriptive information, about two kinds of subject: visitors and accounts. The second is querying user behavior. The third is analysis of three kinds of object: pages, features, and events.

According to the marketplace listing, the Pendo connector supports real-time product data integration, and the listing names four example tasks for it:

1. Customer call preparation
2. Adoption analysis
3. Churn investigation
4. Support ticket enrichment

The listing introduces these four with the words "tasks like," so they are examples of use and do not form a closed list. Two of them, adoption analysis and churn investigation, are framed as studies of product data. The other two, preparing for a customer call and enriching a support ticket, bring Pendo's product data into work done for a customer.